Everyone in the Model Context Protocol (MCP) Server Card Working Group agreed on Omar's new optional field, and he told his team it was now part of the specification. A colleague asked whether agreement in the group is enough.

It is not. For additive spec changes such as Omar's, WG consensus comes first and Core Maintainer approval must follow. For breaking or fundamental spec changes, the path is WG consensus, then Core Maintainer approval plus wider review. If a proposal would expand the group's scope, Core Maintainer approval is required. Omar's field has cleared only the first step, so he should tell his team that it still awaits the Core Maintainers before it counts as an approved spec change.